**Q: Can Ploy in Claude make pages that look like our brand, including landing pages for a specific campaign?**

Yes, according to Ploy's listing in the Claude marketplace. Ploy, an AI marketing platform available as a Claude plugin, is described there as able to build new web pages and update existing ones so that they match your brand. The listing separately says Ploy can create personalized landing pages, and it names two uses for them: campaigns and target accounts. A marketing team could therefore ask for a brand-matched page on its site as well as a landing page tailored to one campaign or one account it wants to reach.